**Does Claude Mythos 5.2 carry a premium, given that access is restricted?**

No. Claude Mythos 5.2, which is limited to organizations verified through Anthropic's verification programs, costs the same as Claude Fable 5.2. Both models use these rates in USD, where MTok means one million tokens:

| Item | Price |
| --- | --- |
| Base input | $8 / MTok |
| 5-minute cache writes | $10 / MTok |
| 1-hour cache writes | $16 / MTok |
| Cache reads | $0.20 / MTok |
| Output | $40 / MTok |

One cost model covers both. Batch processing and fast mode have their own rates, which the two models also share.